**Mid-conversation nudge (advisor tool)**

The mid-conversation nudge is a short reminder used with Claude Platform's advisor tool, a beta feature (header `advisor-tool-2026-03-01`) that lets a faster executor model consult a higher-intelligence advisor model mid-generation. It targets executors that call the advisor too rarely. In a Messages API conversation, if a Haiku executor has not called the advisor during its first assistant turn, your application sends the reminder as another user message before the second assistant turn.